**Questions after turning on SSH remote sessions in Claude Desktop on 3P**

These answers apply to Claude Desktop on third-party (3P) 1.40609.0 or later. An SSH remote session is a Code session whose Claude Code engine runs on a host reached over SSH, with the interface on the user's device. Hosts must be allowed first, through `sshHostAllowlist`.

**Can we decide which SSH client the devices use?**
Yes. Claude Desktop connects through the device's OpenSSH client or its built-in SSH client, and the settings for choosing the client are `sshTransport` and `sshClientPath`. Windows devices have further requirements to prepare for.

**Our servers sit behind a jump host. Is that an option?**
Administrators can allow jump hosts for SSH remote sessions.

**We don't want local Code sessions. Which setting applies?**
Use `disableDesktopLocalSessions`, which turns off local Code sessions.

**What happens when a laptop loses its connection mid-task?**
The engine can keep running on the host while Claude Desktop is disconnected. You have options to keep a long turn running and to alert the user. You can also put a limit on how long engines run with no connection.

**We use Amazon Bedrock. What is specific to it?**
Two things are available: using Amazon Bedrock with a named profile, and resuming a session that is saved on the host. With the AWS profile credential kind, the host needs a profile of the same name.

**The host asks for a password or one-time code. Where does the user type it?**
Claude Desktop prompts for it in the app while connecting.